Sana and her teammate both pick the fast model in Claude Code for small cleanup jobs. Comparing screens, they see different version numbers: she connects through the Anthropic API and he connects through Amazon Bedrock.

Nothing is misconfigured. The `haiku` alias, the short name for the fast and efficient Haiku model, resolves differently by provider. On the Anthropic API it gives Haiku 5.5. It gives Haiku 4.5 on Claude Platform on AWS, Claude Models on Google Cloud (Anthropic managed), Amazon Bedrock, Google Cloud's Agent Platform and Microsoft Foundry.

Claude apps gateway sessions follow another rule. There `haiku` gives Haiku 4.5 if the gateway offers it. Otherwise, on Claude Code v2.1.354 or later, it gives the newest Haiku that the gateway offers.

Each of them can run `/status` in a session to confirm the model in use.